**An unconfirmed MCP server removal in Claude Code**

Suppose you run `claude mcp remove` on a `user`-scope or `local`-scope Model Context Protocol (MCP) server, and Claude Code then fails to read `~/.claude.json` to check that the entry is gone. The removal may or may not have reached the disk. A missing file isn't proof of success either: with the reason `the file was not found`, the server could remain configured. Claude Code ends its output in this case with `then remove the server again if it is still listed`, and the phrase that identifies the error is `may not have been removed`.